So that a wrong organization in a TRES Finance ledger link can be fixed in one shot, Claude is instructed to name the subdomain it used when it hands the link over. The user is not asked for that subdomain beforehand. It is read from the `orgName` field returned by the MCP `get_viewer` query:

```graphql
query { viewer { orgName } }
```

Both rules, looking the value up and reporting it afterwards, are set by tres-ledger-link, a skill of the TRES Finance plugin for Claude Code.